`remote: access denied by the git proxy` appears in the log of a Claude Code self-hosted runner when a session that Anthropic does serve through the Anthropic git proxy is refused anyway. Two example causes are an organization policy that denies git access for the session and a session that isn't authorized for the repository. The remainder of the log line gives the reason. Self-hosted environments, where runners execute cloud sessions inside your network, are in public beta on Team and Enterprise plans.